**Charting why runners get started**

Daniel maintains dashboards for a fintech infrastructure team and wants a chart of on-demand runner starts broken down by cause. His company runs Claude Code self-hosted environments (public beta on Team and Enterprise plans), where the orchestrator calls a `spawn-runner` hook for each spawn request.

The label he needs is `CLAUDE_RUNNER_SPAWN_REASON`, passed to the hook when the orchestrator runs Claude Code v2.1.318 or later. Its values are `session_created`, `no_runner_registered`, `hook_failed`, `runner_lost`, `runner_reported_failure`, `resumed`, `requeued`, `server_retry` and `prewarm`. Daniel adds an "other" bucket too, since the variable can be unset and Anthropic can add values.

One limit shapes how he reads the chart: each value gives only the last cause that Anthropic recorded for the session, not its history. A single value can't tell him everything that happened to a session earlier.